# Choosing Bash, Python or Node.js for a Claude Code status line script

A Claude Code status line runs a script that reads JSON session data from stdin and prints text for the bar at the bottom of the interface. Anthropic's examples come in three languages that display the same information, so the choice depends on which tools you have and prefer.

| Task | Bash | Python | Node.js |
|---|---|---|---|
| Read stdin | `input=$(cat)` | `data = json.load(sys.stdin)` | `process.stdin.on('data', ...)`, then `JSON.parse` on `'end'` |
| Format cost | `printf '$%.2f' "$COST"` | `${cost:.2f}` in an f-string | `cost.toFixed(2)` |
| Folder name from `workspace.current_dir` | `${DIR##*/}` | `os.path.basename` | `path.basename` |

**Pick Bash if `jq` is available.** It extracts the estimated cost and the elapsed milliseconds, with `// 0` as the fallback for null:

```bash
COST=$(echo "$input" | jq -r '.cost.total_cost_usd // 0')
DURATION_MS=$(echo "$input" | jq -r '.cost.total_duration_ms // 0')
```

After formatting, the script prints `echo "[$MODEL] 💰 $COST_FMT | ⏱️ ${MINS}m ${SECS}s"`.

**Pick Python to read and parse in one step.** Chained `.get` calls plus `or 0` absorb missing and null values:

```python
cost = data.get('cost', {}).get('total_cost_usd', 0) or 0
duration_ms = data.get('cost', {}).get('total_duration_ms', 0) or 0
```

Its output statement prints `f"[{model}] 💰 ${cost:.2f} | ⏱️ {mins}m {secs}s"`.

**Pick Node.js if event-based stdin suits you.** Optional chaining guards the reads:

```javascript
const cost = data.cost?.total_cost_usd || 0;
const durationMs = data.cost?.total_duration_ms || 0;
```

Git handling also differs in the multi-line examples. All three call `git branch --show-current` and drop the branch segment when the directory is not a git repository. Bash tests beforehand with `git rev-parse --git-dir > /dev/null 2>&1`. Python catches the failure with try/except and Node.js with try/catch, and both suppress stderr.